**How can I tell whether prompt caching is working? (Claude, C#)**

*So I added `CacheControl = new CacheControlEphemeral()` to my system block, and the calls succeed, but I honestly have no idea if anything is being served from the cache. Where do I look?*

Look at the usage data on the response. The Anthropic C# SDK reports prompt caching for the Claude API through two properties of `response.Usage`: `CacheCreationInputTokens`, for tokens written to the cache, and `CacheReadInputTokens`, for tokens read from it. Print both after a call:

```csharp
Console.WriteLine($"created: {response.Usage.CacheCreationInputTokens}");
Console.WriteLine($"read: {response.Usage.CacheReadInputTokens}");
```

A cache hit shows up in the read count, so watch that number on the repeated requests.